`lookup_project_status` is an example Claude Messages API tool definition for Meridian, a fictional engineering consultancy. It combines a required string parameter, `project_id`, with an optional array parameter, `fields`, whose items are limited by an `enum`. It also carries `input_examples`, which must be valid against `input_schema` or the API returns a 400 error. The description is cut short here.

```json
{
  "name": "lookup_project_status",
  "description": "Returns current facts about a single Meridian …",
  "input_schema": {
    "type": "object",
    "properties": {
      "project_id": {
        "type": "string",
        "description": "Full Meridian job number in the format MEG-YYYY-NNNN, e.g. MEG-2026-0142."
      },
      "fields": {
        "type": "array",
        "items": {
          "type": "string",
          "enum": ["phase", "status", "lead", "hours", "deadline", "site", "client"]
        },
        "description": "Which fields to return. Omit to return everything."
      }
    },
    "required": ["project_id"]
  },
  "input_examples": [
    {"project_id": "MEG-2026-0142", "fields": ["phase", "status"]},
    {"project_id": "MEG-2024-0233"}
  ]
}
```